Search results in the Claude Messages API, sent as `search_result` blocks of developer content, need no prompt engineering to be cited. Once citations are enabled, the developer simply asks the question, and a supported model such as claude-opus-5-6 returns citations on whichever response text blocks rely on the supplied content. The known pitfall is a prompt that demands JSON-only output: such a response might carry few citations or none.